Running `reseal` on Docker Compose encrypts the secrets that self-hosted Claude Managed Agents still holds unencrypted. Issue both commands from the new Compose directory. The first starts the server, and the second picks the `cma-server` binary for the machine's architecture and runs `reseal` with the server's config file:

```bash
docker compose up --build -d cma-server
docker compose exec cma-server sh -ec '
  case "$(uname -m)" in x86_64) plat=linux_amd64 ;; aarch64) plat=linux_arm64 ;; esac
  exec "/opt/cma-server/bin/$plat/cma-server" reseal -config /etc/cma-server/config.yaml'
```